**Q: I'm building an allowlist of model IDs for desktop automation. Do Fable and Mythos belong on it, and which Opus releases?**

Both families support computer use. The IDs are:

- Fable: `claude-fable-5-2`, `claude-fable-5-1`, `claude-fable-5`
- Mythos: `claude-mythos-5-2`, `claude-mythos-5-1`, `claude-mythos-5`
- Opus: `claude-opus-5-6`, `claude-opus-5-5`, `claude-opus-5`, `claude-opus-4-8`, `claude-opus-4-7`, `claude-opus-4-6`, `claude-opus-4-5-20251101`

Record a tool version next to each ID, because support doesn't mean every version works. For instance, Claude Opus 5.5 on the Claude API takes only `computer_toolset_20260801`, while Claude Opus 4.7, 4.6 and 4.5 need `computer_20251124` with a beta header. Several Sonnet and Haiku models support computer use as well.